Brackets mean different things across the Claude Platform Compliance API, so check which kind of filter is being sent. Empty brackets at the end of a name mark a filter that takes an array, such as `activity_types[]`. Brackets around a range operator, as in `updated_at[gte]`, belong to the Safety Cases API alone; the other range filters use dot notation, for example `created_at.gte`. Moving between pages uses neither form: the endpoint determines whether the parameter is `after_id`, `before_id`, or `page`.